# Test plan for a parser of raw Claude streaming events

A team that calls the Claude Messages API without an SDK parses the server-sent events itself. The fixtures below cover sequences that are valid but easy to mishandle. A delta is the typed update that a `content_block_delta` event applies to the `content` block at its `index`.

| Fixture | Expected behavior |
|---|---|
| Two `text_delta` events at index 0, with `"text": "Hello"` and `"text": "!"` | Block 0 reads `Hello!`. |
| Deltas for index 0 and later for index 1 | Each delta updates only the block that its `index` names. |
| No `ping` events, then the same stream with many | The output is identical. A stream can carry any number of `event: ping` entries with `data: {"type": "ping"}`, anywhere in the response. |
| An event with a made-up type name | The parser carries on. The versioning policy permits new event types, and code should handle unknown ones gracefully. |
| A thinking block with one empty `thinking_delta` and then a `signature_delta` | The block is accepted. Reasoning can stream this way when the thinking display setting is `"omitted"` or `"updates"` (beta). |
| Empty `thinking_delta` events followed by ones with text | The text is kept, since a block with text can open with empty deltas. |
| A strict tool call whose input arrives all at once at the end | The input is assembled correctly. |
| A strict `tool_use` block with no `content_block_stop` | The parser does not hang, and it expects no further block. |
| A `tool_use` block with a stop reason other than `tool_use` | No tool runs. |

These fixtures do not describe Amazon Bedrock's `bedrock-runtime` endpoint, which does not stream plain server-sent events.